To save a server, a podcast network's developer plans to run an audio-transcoding container next to the containers that link the episode database to claude.ai, all on one Docker network.

An MCP tunnel in Claude Enterprise rules that layout out. The stack's proxy, `mcp-proxy`, routes requests to the MCP servers and doesn't authenticate its caller. Any process that can reach the proxy can therefore reach those MCP servers, and the transcoder would be one such process.

A Docker Compose deployment keeps other processes away from the proxy in three ways:

* The Compose file contains no `ports` entries.
* Other containers stay off the Docker network that Compose creates.
* Only a limited set of people can run processes on the host.

The developer keeps the transcoder off the tunnel's network and reviews who can run processes on the Linux host.